**Which `_meta` keys does MCP itself claim?**

The Model Context Protocol (MCP) specification 2026-07-28 reserves these keys in `_meta`, the metadata field on client and server interactions:

- `progressToken` opts the request into progress notifications.
- `io.modelcontextprotocol/protocolVersion` gives the protocol version for a request.
- `io.modelcontextprotocol/clientInfo` gives the client name and version.
- `io.modelcontextprotocol/clientCapabilities` gives the client capabilities relevant to a request.
- `io.modelcontextprotocol/logLevel` sets the minimum log level the server should emit for a request.
- `io.modelcontextprotocol/serverInfo` gives the server name and version.
- `io.modelcontextprotocol/subscriptionId` correlates a notification with its originating subscription.
- `traceparent`, `tracestate` and `baggage` propagate OpenTelemetry trace context.

Official extensions define further keys under the `io.modelcontextprotocol/` prefix. Implementations MUST NOT make assumptions about values at reserved keys.